**Lab Notebook: Trying the Activity Feed With Only Claude Console**

*Goal.* Learn how the Compliance API Activity Feed pages before our team has any Claude Enterprise organization.

*Entry 1.* A feed-only test does not require Claude Enterprise. What it requires is an eligible standalone Claude Console organization. My first test organization showed a page-not-found error at `platform.claude.com/data-controls/compliance`. That result, like a page without the **Compliance API** section, marks an organization as ineligible for self-service enablement.

*Entry 2.* A second test organization displayed the section. As its organization admin I enabled the Compliance API and then created a new Admin API key for the queries. Test organizations go through the same enablement process as production ones, so these steps carry over.

*Entry 3.* Ordering: the most recent activity comes first. When `created_at` values are equal, the activity ID breaks the tie.

*Entry 4.* Catching up is cursor-driven. The reader walks pages forward using `before_id`, and `has_more` tells it when to stop. Once `has_more` is `false`, the reader is at the present, and the `first_id` of that last response is the cursor for the next round.

*Entry 5.* Planning ahead for a Claude Enterprise parent. One parent can have many linked claude.ai and Claude Console organizations, so staging and production can be separate. API keys, projects, members, and billing would remain per organization, whereas identity, SSO, and SCIM would be shared. The Compliance API's List organizations capability returns the linked organizations with one key.